**Receiving commands in a Zoom Video SDK web app**

A payload of `{senderId, senderName, text, timestamp}` is what a Zoom Video SDK for Web app gets when a command arrives, through the `command-channel-message` event. A second event, `command-channel-status`, passes a `ConnectionState` describing the channel. On the sending side, text can be addressed to the whole session with `send(text)` or to a single participant with `sendToUser(userId, text)`. The feature client that owns those two methods is `CommandChannel`, per the partner-built Zoom plugin's web reference.

```typescript
const client = ZoomVideo.createClient();
client.on('command-channel-message', ({ senderId, senderName, text, timestamp }) => { /* command received */ });
client.on('command-channel-status', (state) => { /* ConnectionState */ });
```